After a week of paying for short-video ads, the founder of a small skincare brand sees the ad platform reporting one result count and her customer database showing a different number of leads. She wants to see both without having them mashed together.

The marketing-monday skill, part of Anthropic's Small Business plugin, keeps them apart. When TikTok Ads is connected, it supplies the paid layer to the first step of the weekly growth brief through the `growth-pulse` skill. That layer consists of last week's spend, results, and cost per result, shown beside the sales trend. The skill tells Claude to report those figures as the platform's own claim, placed next to the CRM's lead count, and never to blend the two. She reads what TikTok Ads says and what her CRM says as two distinct numbers.